"RULE_88_HIT" is all a course author at an online language school sees when Claude refuses her request. She resubmits the same text three times, unaware that the school's checker objects to a pasted exam answer key.

The checker is an AI security server for Inference hooks, which are available only to Claude Enterprise organizations: Anthropic posts each governed request to it and receives an allow or deny verdict. The `deny_reason` it returns is shown to the person whose request was blocked, so the text should be written for that person. Tell them what to change, such as which kind of content to remove, rather than emitting a scanner code that only your team can interpret.

A useful replacement reads: "Your message includes an exam answer key. Remove it and try again." Stay within 500 characters, where the text is truncated, and keep the rule code in your stored verdict record.